Several writers at a game studio have asked for a higher Claude spending cap, and producer Anneke wants a small internal tool for seeing the newest asks and saying yes or no to each.

The Claude API handles these as spend limit increase requests, with four organization endpoints:

```
GET  /v1/organizations/spend_limit_increase_requests
GET  /v1/organizations/spend_limit_increase_requests/{spend_limit_increase_request_id}
POST /v1/organizations/spend_limit_increase_requests/{spend_limit_increase_request_id}/approve
POST /v1/organizations/spend_limit_increase_requests/{spend_limit_increase_request_id}/deny
```

The first call lists the requests with the most recent first, so the newest ones appear at the top of her queue. The second retrieves a single request by its ID. The two POST calls make the decision: `/approve` approves a pending request and `/deny` denies a pending request. Both actions are described for requests that are pending, so Anneke's tool shows its two buttons on those entries.